`~/.claude/themes/` is the directory that holds custom Claude Code themes, one JSON file per theme. A theme's slug is its filename with the `.json` extension removed, so `~/.claude/themes/dracula.json` has the slug `dracula`. Selecting a custom theme in `/theme` stores `custom:<slug>` as your theme preference, which for that file is `custom:dracula`.